Taking a double exponential where a weaker condition would suffice earned Aletheia's output the verdict "somewhat overkill" in the Erdős paper, according to Anthropic's math-olympiad skill. The skill cites that criticism even though it treats Aletheia's PDFs as the standard of polish that raw IMO output fails to reach. The example shows what the presentation pass, a cleanup of an already verified proof by a fresh agent, is meant to strip out. The skill's file `presentation_prompts.md` puts it this way: "The presentation pass is where overkill goes to die."